Kwame is building event-ticketing tools for Claude. One must ask the buyer to confirm a date partway through, another should show a sales chart, and a third only looks up an order.

The `build-mcp-server` skill in Anthropic's mcp-server-dev plugin sorts such Model Context Protocol (MCP) tools three ways. Simple structured input, such as picking from a list, entering a value or confirming, calls for elicitation, which is spec-native and needs zero UI code. Host support for it is rolling out (Claude Code ≥2.1.76), so it should always be paired with a capability check and a fallback. Rich or visual UI, such as charts, custom pickers with search or live dashboards, calls for MCP app widgets, which are iframe-based, need `@modelcontextprotocol/ext-apps` and are covered by the `build-mcp-app` skill. A tool needing neither, like Kwame's order lookup, is a plain tool returning text or JSON.